**Q: Claude WIF exchange failing. How do I inspect the token I sent, and what do I check first?**

For Workload Identity Federation (WIF), the Claude Console authentication history usually names the failed step. If you need to work from the JWT itself, decode its payload:

```bash
jq -rR 'split(".")[1] | gsub("-";"+") | gsub("_";"/") | @base64d | fromjson' <<< "$JWT"
```

Then compare the result with your registered issuer and federation rule in this order:

1. Check `iss` against the issuer's `issuer_url`.
2. Check `aud` against the rule's `audience`.
3. Check `sub` against `subject_prefix`, and each entry in the rule's `claims` map.
4. Check the time claims `exp`, `nbf` and `iat`.
5. Check that the JWKS, the issuer's set of public signing keys, is reachable or current.